**Finding a value in the response to a user profile update**

Code that needs `account_status`, `country`, `entity_type`, `reference_id`, `onboarded_at`, `email_hash` or `name_hash` after updating a Claude API user profile reads them from the nested `external_user_details` object. At the top level of the response sit `created_at` and `updated_at`, `enforcement_status` and `enforcement_actions`, `programs`, `policy_attestations`, `metadata`, `name`, `access_type`, `type` and `id`. This structure is the `BetaUserProfile` object, which the beta Update User Profile endpoint (`POST /v1/user_profiles/{user_profile_id}`) sends back.